A novelist's editing assistant works through a manuscript in one long conversation. Its fast model checks in with a stronger model every few chapters, and each check-in has that model read a transcript that is mostly the same as last time.

The assistant uses the advisor tool (Messages API, beta header `advisor-tool-2026-03-01`), where an executor model consults an advisor model. The tool's `caching` parameter turns on prompt caching for the advisor's own transcript across calls in a conversation. It takes an object or null, and the default `null` leaves it off.

```json
{
  "type": "advisor_20260301",
  "name": "advisor",
  "model": "claude-opus-5-6",
  "caching": {"type": "ephemeral", "ttl": "1h"}
}
```

The `ttl` value is either `"5m"` or `"1h"`. The developer has no breakpoints to place. `cache_control` on a content block marks a breakpoint, whereas `caching` simply switches the feature on or off, and the server chooses the cache boundaries.